A technical writer, Sam, needs to get back to an outline that Claude produced much earlier in a long Claude Code session. The mouse wheel is slow, and Sam doesn't want to adjust any speed setting. Sam also misses scrolling the way the terminal normally does it.

In fullscreen rendering, Claude Code scrolls the conversation itself instead of leaving that job to the terminal. Two options suit Sam. To move faster without changing the scroll speed, Sam presses `PgUp` and `PgDn`, which scroll half a screen at a time.

To use the terminal's native scrollback instead, Sam runs:

```
/tui default
```

This command switches Claude Code to the classic renderer.